# Questions and Answers: Claude Code Inside Mintlify's Engineering Team

Mintlify is a developer documentation platform. The answers below come from Anthropic's case study of the company.

**What did Mintlify's engineers do with Claude Code?**
They used it for daily development, which covered implementing features, refactoring legacy code, debugging complex issues and writing tests. It proved particularly valuable for framework migrations and for understanding unfamiliar parts of the codebase. Engineers started using it on the day they installed it.

**Is there a concrete example of time saved?**
An authentication system refactor was estimated at 3-4 days of work and was completed in 6 hours.

**How much of the team's code came from Claude?**
Engineering manager Nick Khami said: "Everyone on our team is writing far more code using Claude than they are manually." He added that Mintlify's engineers found Claude the best for programming and preferred it to all other models they had tried.

**What changed in engineering speed?**
The case study reported a 3-4x increase in code output per engineer and 50% faster time-to-market for new features. Features shipped at 3-4x the previous rate, and a feature request that once took 3-4 weeks to reach deployment took 1-2 weeks.

**Did the reported results extend beyond engineering?**
They did, because Mintlify also uses Claude in customer-facing products. Its AI documentation assistant resolved 67% of documentation queries without human intervention, and documentation bugs and outdated content dropped by 40%. Customer retention improved by 15%, with the assistant becoming a differentiator that prospects specifically cited when choosing Mintlify.